The Long Session plugin on the Claude marketplace tells Claude to write a handoff when the context passes a token threshold. A handoff is a document that allows a fresh Claude Code session to carry on the current work without the existing conversation. According to the plugin's listing, the instruction comes once per 50k band, and it also comes before Claude runs a plan that was approved late.